`ZoomVideoSDKShareStatus_Pause` is the Zoom Video SDK status reported when a user pauses a screen share. According to the Zoom plugin's Windows screen share example, the canvas subscription remains active in this state, so the app need not unsubscribe. The `HandleSharePause` method of `ScreenShareManager` only looks up the tracked share and leaves room for an optional "Share Paused" overlay.

```cpp
// Optionally show a "Share Paused" UI overlay
// The canvas subscription remains active
auto* sub = FindSubscription(action);
if (sub) {
    // You could trigger UI update here
}
```